A data analyst's Claude Code mod, an add-on with hooks, announces "export saved" and then "upload started". She watches the top right of her terminal for a box and sees nothing. Later she spots only the second message, lower down.

She is using Claude Code's classic renderer. There, a toast raised with `$.ui.toast` is one line at the right under the prompt, starting with the mod's name, rather than a box at the top right.

In that renderer, a newer toast from the same mod can also take the place of an older one. The debug log, available with `claude --debug`, has a line for the older toast. It ends with `gave way, cut short` if the toast was showing, or `gave way, unseen` if it never appeared. To show both messages, she puts them in one toast.